An indie developer builds a Python tool that drafts product descriptions for a craft shop. When a batch misbehaves, she can't tell which URL was called or what HTTP status came back. She wants both printed, with type hints that her editor understands.

A middleware in the Anthropic Python SDK does this. It is a function that runs around the HTTP send, and its types are imported from `anthropic`:

```python
from typing import Any

from anthropic import Anthropic, APIRequest, APIResponse, CallNext


def logging_middleware(request: APIRequest, call_next: CallNext) -> APIResponse[Any]:
    print(f"-> {request.method} {request.url}")
    response = call_next(request)
    print(f"<- {response.status_code}")
    return response


client = Anthropic(middleware=[logging_middleware])
```

The `APIRequest` exposes `method` and `url` before sending. `call_next(request)` forwards the request to the next handler and gives back an `APIResponse`, whose `status_code` she prints before returning it. The `middleware` list passed to `Anthropic` registers the function on the client.